**Q: What arguments does an Agent SDK hook function get?**

Three, on every event, in both the Python and TypeScript versions of the Claude Agent SDK:

1. **Input data**, a typed object with the event's details. For `PreToolUse`, it includes the tool's name and input.
2. **The tool use ID**, which links the `PreToolUse` and `PostToolUse` events of one tool call.
3. **A context**. TypeScript puts a `signal` property (`AbortSignal`) there for cancellation. Python reserves the argument for future use.

```python
async def my_hook(input_data, tool_use_id, context):
    return {}
```

```typescript
const myHook: HookCallback = async (input, toolUseID, { signal }) => {
  return {};
};
```

When porting from TypeScript to Python, keep the third parameter but don't look for `signal` in it.